**Does the Claude API send some kind of "retract" or error signal when it blocks a streaming answer?**

I was hoping to listen for an event that tells my frontend to wipe what it has rendered so far.

**Answer:** No error event is sent, and nothing is retracted. A streaming refusal, in which a safety classifier stops the response, closes the Claude API stream the normal way. The events that you already received remain exactly as delivered, so the API has no means of taking back text that is on the user's screen. You learn the outcome only at the end, when the stop reason arrives. In the Messages API, check for `stop_reason` `"refusal"` at that point, and have your frontend replace the partial text with a message.